`spinnerTipsOverride` can be set in several Claude Code settings files at once, and its parts combine differently. Tips are pooled, so the spinner shows custom tips from all of the files. The fields `tipsFile`, `label` and `excludeDefault` are each resolved separately: every one is taken from the highest-precedence source that sets it among managed settings, the `--settings` flag and user settings. Project and local settings add plain string tips only. `tipsFile`, `label` and that plain-string rule require v2.1.247 or later.